`/usage` is the Claude Code command to run first when a session costs more than it should. On the Pro, Max, Ultra, Team, and Enterprise plans it breaks your usage down by skill, subagent, plugin, and MCP server. It also flags patterns such as long context or frequent prompt cache misses (the prompt cache discounts re-reading old context while it is warm) once one of those patterns passes 10% of your usage.